**How MCP suggestions get refined as a user types**

Suggestions for a prompt or resource template argument are refined while a user keeps typing, and in the Model Context Protocol (MCP) this happens through repeated requests. The initial input leads the client to ask the server for suggestions. Further typing leads the client to ask again, and this time the server sends back a refined set. Both the first request and the follow-up use the `completion/complete` method.